A user who sets up a passkey to confirm sensitive actions on their account produces a record in the Claude Compliance API's activity feed. The newly enrolled credential is identified by a string such as `"sucr_..."`, which is stored in `credential_id`. Among the results of `GET /v1/compliance/activities`, passkey enrollments of this kind have the type `step_up_credential_enrolled`.